Counting threads against the cap of 25 child threads in a Claude Managed Agents (beta) multiagent session means skipping some entries in the thread list. Each time the primary thread asks the advisor model for guidance, the platform spawns a thread for that consultation, and these advisor threads are exempt from the cap. They can be recognized by two fields. For an agent configured with `claude-opus-5-6` as its advisor, `agent` is `{"type": "advisor", "model": "claude-opus-5-6"}`, and `parent_thread_id` identifies the primary thread.